**Keeping a conversation alive across turns in a persistent container**

A chat bot hosted in a persistent container needs each session to stay open so that later messages become further turns of the same session. With the Claude Agent SDK, the way to do this depends on the language of the application. A developer working in Python holds the session open across turns with `ClaudeSDKClient`. A developer working in TypeScript adds each new turn to the active session through streaming input.